Debugging with logs from Serverless Functions or Object Storage, speeding up a query that runs slowly, and finding something in the Neon documentation are three jobs a user can hand to Claude in plain language. The marketplace entry on claude.com that supports them is the Neon connector, whose description lists querying those logs for debugging, tuning slow queries and searching Neon docs.